**Checking whether a Slack channel is already in Claude Tag**

A Slack channel that is already set up in Claude Tag may hold stored settings, and a first Terraform apply clears those that the configuration omits. A channel lookup through the beta Claude Tag API, which Claude Enterprise organizations can use, shows which case you have. A returned channel calls for an import, or for spelling out every setting worth keeping. A channel missing from the lookup is ready for a new `anthropic_beta_claude_tag_slack_channel` resource.